**When to use `tool_choice={"type": "any"}`**

`tool_choice={"type": "any"}` is the Claude API setting that requires Claude to call one of its tools, with Claude choosing which. It suits applications where a non-tool response should never occur. An SMS chatbot is the typical case: sending a text message through a tool is its only way to communicate with a user, so every turn should be a tool call. The setting is accepted on Claude Haiku 5.5. Claude Opus 5.5, Claude Sonnet 5.5 and Claude Fable 5.1 reject it with a 400 error.